**Answering a legal question across several agreements**

To answer a question about one of several sublease agreements, you can summarize all of them when they are ingested, score the summaries when a query arrives, and let Claude read only the best match in full. Anthropic's Claude Cookbook guide "Summarization with Claude", dated August 7, 2024, calls this retrieval-augmented generation technique Summary Indexed Documents and packages it as a Python class named `LegalSummaryIndexedDocuments`. Its methods run in this order:

1. `add_document(doc_id, content)` for storage
2. `generate_summaries()` at ingestion
3. `rank_documents(query)` for scoring
4. `extract_relevant_clauses(doc_id, query)` on the highest-scoring document